**An error on `-c-verbose` or a dash-led value**

Running options together as `-c-verbose` instead of `-c --verbose` causes an exit with an error in one Claude Code command. So does a `--resume` value beginning with a dash, or piped input that is a single word led by a dash. Version 2.1.359, released January 5, 2027, added these errors because the arguments could be misread. The command concerned is `claude --bg`.